**Q: Someone told me ChatPlace ran a blind test and about nine in ten people picked Claude. True?**

That matches Anthropic's case study on ChatPlace, a startup whose AI products run content and audience communication for Instagram creators. In a blind comparison with early testers of ChatPlace's product, nine out of ten users preferred Claude's responses. The comparison was part of ChatPlace's testing of multiple model providers, after which it chose Claude Opus, Sonnet and Haiku. The case study doesn't state how many testers took part, which Claude version they judged, or which models it was compared with.